A useful report on work orders that differ between production data and the ERP does three things. It says how many agree, it explains that the others fall on dates the production export does not yet cover, which makes them a window gap and not a data problem, and it advises re-running after the next export. That is the shape of an invented example, with 412 of 447 orders agreeing, in the Claude for Manufacturing plugin's file `absent-is-not-zero.md` from Anthropic. The file dismisses the bare alternative, "35 mismatches found," as "true and useless."